Maren manages the computing tools for a small immunology lab. The lab's analysis work already happens on a 10x Genomics platform, and several colleagues use Claude every day. They have asked her whether the assistant can be connected to that platform, and she wants to know if something exists before she considers other options.

The Claude plugin marketplace lists an extension for this purpose, called 10x Genomics Cloud. Its listing is at claude.com/marketplace/plugins/10x-genomics-cloud, with the one-line summary "Interact with 10x Genomics Cloud platform." According to the listing, the extension enables Claude to interact with the 10x Genomics Cloud platform, which is the connection Maren's colleagues asked about. The extension shares its name with the platform it connects to.

To get it, Maren opens that marketplace page and follows the "Add to Claude" link, which opens in a new tab.